**Export and import between computers** lets Claude for Government members move Claude Desktop data by exporting a zip file on one machine and importing it on another. It places two requirements on the hardware involved. Both computers need an up-to-date Claude Desktop, and both need the same operating system. An administrator must also have turned the setting on, since it is off by default.